**Just pick one effort level for Claude Opus 5.6 and ship, or compare?**

Compare. Testing several effort levels is a migration step for Claude Opus 5.6 no matter which model you're leaving, so run your own workload at more than one level before you choose. For some starting models there's an added reason: the default effort on Claude Opus 5.6 is lower than on Claude Opus 5, Claude Opus 4.8 and Claude Opus 4.7. A separate item tells code from Claude Opus 5, 4.8, 4.7, 4.6 and 4.5, and from Claude Sonnet 5.5 and Claude Sonnet 5, to set the effort level explicitly. The testing step covers all starting models, including ones without that item.